A placeholder encryption key and a shared bucket are what a developer at a freight-brokerage platform has on hand. The plan is to plug them in today, swap the key later, and reuse the bucket when the European subsidiary sets up its own Anthropic organization.

Both halves of that plan fail on Claude Platform. In a workspace with Enterprise Frontier Safeguards (EFS) on, attaching a customer-managed key is permanent. Once the bucket is attached, no other Anthropic organization can use it for customer-owned storage, and that includes the subsidiary's.

The developer should create and register the key meant for long-term use before creating the workspace, or go without one, since customer-managed keys are optional. The bucket should be one meant for the organization that carries customers' traffic, and the subsidiary will need a different bucket.